**Keyboard focus in a Claude Code mod**

Keyboard focus decides whether a key press reaches the controls that a Claude Code mod drew. A mod is a plugin that can draw its own interface, such as a pane (a sidebar or framed region) or the band above the prompt. When the user presses a key, Claude Code works out which control it is for and runs that control's callback, but only while the mod's pane or band holds the focus. Two cases fall outside this rule: a digit hotkey on the band, and an `action` binding.